Minutes after a cleanup of old certificate entries, a game studio's build-status assistant stops getting answers from one of its hosts. The assistant is Claude calling an internal MCP server through an MCP tunnel in Claude Enterprise. The developer wonders whether waiting a while will clear the failures.

If the cleanup revoked the certificate authority (CA) that this host's install still uses, waiting does not help. Revoking a CA makes requests fail immediately on any install still using it, and they keep failing until one of two things happens: an Owner adds the CA again, or the developer replaces it. To see which CA the install uses, the developer prints its SHA-256 CA fingerprint of 64 hexadecimal characters and compares it with **Certificates** on the tunnel's page. On a release before 3.0.0, that fingerprint comes from the Anthropic account team.